A setup guide for an architecture firm's internal tools team includes a step for Tab suggestions in the Claude API command-line tool. It works for the zsh users, but a colleague in PowerShell reports that the command acts as though a word were missing. The guide's author had removed the quotes as clutter.

Shell completion for the Anthropic CLI comes from `ant '@completion'` followed by one shell name: `zsh`, `bash`, `fish` or `pwsh`. The single quotes have to stay, because PowerShell treats an unquoted `@completion` as a variable and drops it.

The corrected guide lists one line per shell, and each person runs the one that matches:

```sh
ant '@completion' zsh
ant '@completion' bash
ant '@completion' fish
ant '@completion' pwsh
```